**Q: I noticed something called Flexpa in the Claude marketplace. What is it, and what would I use it for?**

Flexpa is a health data interoperability company, and its listing in the Claude marketplace is a connector for your own health records. The connector gathers those records, from your doctor's office to your health insurance, into one place. Once they are together, you can ask questions about your care in plain language.

The listing sums it up this way: "All your health records, from your doctor's office to your health insurance, in one place". It covers both the clinical side, such as conditions, medications and lab results, and the insurance side, such as coverage and claims. Flexpa offers it for reviewing your own records, and it does not provide medical advice.